The model check is one of two tests the Claude API applies to a replayed `thinking` block under preserved thinking. It asks whether the model now reading the block can read blocks from the model that produced it, and its result is reported as `model_binding_mismatch`. Changing `model` mid-conversation triggers this check. The same change does not count as an edit for the other test, the prefix check, because the `model` field is not part of the compared prefix.